**Which binary to update for `claude_code_version_too_old`**

The `claude_code_version_too_old` error is based on the version reported by the Claude Code binary that made the request. Update that binary, then start a new session. Except in a self-hosted environment, the binary's origin decides the method:

| Binary that made the request | Update method |
| :- | :- |
| A Claude Code you installed | Run `claude update` |
| The Claude desktop app | Update the app |
| The binary the VS Code extension bundles | Update the extension |